One PowerPoint text frame can carry several headers, each with its own bullets, when paragraphs are assigned level 0 or level 1. An illustrative list, made of sample text only, shows the mix:

```python
content = [
    ("Key Findings", 0),
    ("Revenue grew 40% YoY to $50M", 1),
    ("Expanded to 3 new markets", 1),
    ("Recommendation", 0),
    ("Proceed with strategic initiative", 1),
]
```

On the same slide, the title is located by type with `if ph_type == 1:` and the body by index with `elif idx == [BODY_IDX]:`. This is the content slide example in the SKILL.md template of ppt-template-creator, a skill in Anthropic's anthropics/financial-services repository.